Lucía runs an online film club and asked a volunteer programmer for one convenience: when she opens the session page, her screen and its sound should start going out to members automatically, with no click from her.

The sound cannot start that way. The club's page is built on the Zoom Video SDK for Web, and the Zoom plugin's screen share guide states that share audio requires a user gesture, meaning an action by the user on the page. The rule comes from browsers, which require user interaction to share audio.

The volunteer therefore gives Lucía a button and starts the share from its click handler, passing the `audio` option, which shares system or tab audio:

```javascript
const stream = client.getMediaStream();
const canvas = document.createElement('canvas');

const startShare = async () => {
  await stream.startShareScreen(canvas, {
    audio: true,
  });
};
```

Afterwards `stream.getShareAudioStatus()` reports the share audio status.